Three weeks into adding interactive server interfaces to her company's internal assistant, Elena has a tangle of hand-written code. One file creates iframes, another relays messages, a third forwards tool requests to the server, and she has yet to start on the rules that limit what embedded pages may do.

She is building host support for MCP Apps, the interactive HTML interfaces that Model Context Protocol (MCP) servers return for display in a chat. The MCP Apps SDK includes an App Bridge module (also written AppBridge) that does this work for a host. It handles rendering apps in sandboxed iframes, message passing, tool call proxying and security policy enforcement, the same four jobs on her list.

The `basic-host` example in the `modelcontextprotocol/ext-apps` repository shows how to integrate App Bridge. The other route for client developers is the `@mcp-ui/client` package of React components.